Some applications offer no API, and Anthropic's Claude Platform has a capability aimed at automating work in them. The approach is to let Claude see a browser or desktop and operate it. This capability is named computer use, and it appears alongside tool use, which covers Claude's interaction with external tools and APIs.